One accuracy figure merges a classifier's results on positive cases with its results on negative cases, so it hides which side the errors fall on. When an eval for a Claude API classification task includes both kinds of case, accuracy should not be the only number reported. The class balance item of the eval health checklist for Claude Platform names the measures to prefer in that condition: precision, recall and specificity.